**Does uploading a document first make it free to ask about?**

No. Storing a contract or report through the Files API costs nothing, but the charge appears when the content is used in a Messages request on the Claude API. At that point the file's content is billed as input tokens. Referring to the document by its `file_id` saves re-uploading it, and it leaves the input-token pricing of the content in place.